# Decision guide: is this task right for a Claude Code agent team?

Agent teams in Claude Code coordinate several instances: a lead session assigns tasks, and teammates carry them out independently. The feature is experimental and needs `CLAUDE_CODE_EXPERIMENTAL_AGENT_TEAMS=1` in `settings.json` or the environment. These questions help decide whether and how to use it.

**Is this your first team?** If so, pick something clearly bounded that needs no code written, such as a PR review, library research or a bug investigation. Such tasks demonstrate parallel exploration and avoid the coordination difficulties of implementing in parallel.

**Would two teammates edit the same file?** That causes overwrites. Divide the work so every teammate owns a distinct set of files. For same-file edits, sequential tasks or work with many dependencies, a single session or subagents, which work inside one session, are more effective.

**Is the task substantial?** Claude judges from the task whether to spawn teammates. When none appear after a request, one possible reason is that the task wasn't complex enough to warrant a team.

**How many teammates can the work justify?** No hard limit exists, so weigh the costs:

| Constraint | Effect of adding teammates |
| :- | :- |
| Token cost | Rises linearly, since each teammate has its own context window and uses tokens independently |
| Coordination overhead | More communication, more task coordination, more potential conflicts |
| Speed | Beyond a certain point, no longer improves in proportion |